**`--debug` and `--base-url` at a glance**

`--debug` and `--base-url` are both global flags of `ant`, the CLI for the Claude API. The first writes the complete HTTP request and the complete HTTP response to stderr. The second replaces the API base URL that the command sends its request to.

```bash
ant models list --debug 2> http-trace.log
```

Because the HTTP details go to stderr, the shell redirection in this example collects them in `http-trace.log`, apart from the command's standard output.